**`create_keyword_prompt(question)`**

`create_keyword_prompt` builds the keyword prompt in the Claude Cookbook's Pinecone retrieval-augmented generation recipe (Python, February 18, 2024, written for claude-2.1). The prompt includes the user's question and asks Claude for a list of 5 very diverse search keywords for finding products on Amazon. It specifies the output as JSON with one property, "keywords", that is a list of strings, and it adds the instruction "Only output valid JSON."

```python
def create_keyword_prompt(question):
    return f"""\n\nHuman: Given a question, generate a list of 5 very diverse search keywords that can be used to search for products on Amazon.
The question is: {question}
Output your keywords as a JSON that has one property "keywords" that is a list of strings. Only output valid JSON.\n\nAssistant:{{"""
```